**Changing what Claude flags in pull requests**

A team may find that Claude's inline comments on its GitHub pull requests raise the wrong things for its repository, such as a type of finding that keeps returning after people disagree with it. What gets flagged is adjustable. Claude Code Review takes its customization from two files, `REVIEW.md` and `CLAUDE.md`, and a maintainer can add a rule to the first to deal with a recurring finding.